**Per-model prompts never change at runtime in our app, so they can't count as edits for preserved thinking. Right?**

They can. Preserved thinking's prefix check asks whether the conversation before a replayed `thinking` block is unchanged, and differences in `system` or `tools` break it. Suppose model A produces a block under prompt A, then model B receives the conversation under prompt B. If B prefix-checks A's blocks, it sees a different prompt, even though both strings are constants in your code. A fixed tool set per model fails in the same way, with patterns such as `system_rerendered` or `tool_set_changed`.

The condition matters: the break occurs when one model prefix-checks another's blocks. Wherever that holds, send both models the same `system` and the same `tools`.